**Why a Claude Fable 5.2 agent quits early, and how a system prompt changes that**

An agent working through a long, multistep task should keep going until the work is complete. Claude Fable 5.2 sometimes ends its turn sooner. The early ending takes one of three shapes: the model lists what is left to do, offers to continue, or halts at an ordinary obstacle such as a timeout. These endings are more frequent at `low` and `medium` effort, where effort is the setting that governs how much the model thinks, how many tool calls it makes and how many tokens it uses.

Anthropic's suggested remedy is a system prompt section headed "Finishing work". It asks the model not to stop while it still owes work the user requested, and to press on with anything that doesn't depend on an answer from the user. It also names the ordinary obstacles: errors, timeouts, locked files, empty results and failing tools. The model is told to diagnose these first, then get past them by waiting and retrying, fixing the request, or turning to another tool or source. The text is a starting point that you adapt to your own use case.

Anthropic measured the effect by replaying recorded sessions from an agentic coding product on Claude Fable 5.2 at `medium` effort, using a version of this text. About half as many sessions ended with unfinished work that could have been continued. The improvement was uneven across the ending types. Most endings that ask permission or offer to continue went away, but endings that list the remaining work and then stop did not. The cost was a rise in output tokens of about 30 percent.